**Does the order of `instanceof` checks matter when catching Claude SDK errors in TypeScript? I assumed the classes were unrelated.**

They are related, so the order matters. In `@anthropic-ai/sdk`, all the typed error classes extend `Anthropic.APIError`. A check for that base class placed first would also match bad requests, invalid keys and rate limits, and the specific branches would be skipped. Go from most specific to least specific, with `Anthropic.APIError` last:

```typescript
try {
  await client.messages.create({
    model: "claude-opus-5-6",
    max_tokens: 16000,
    messages: [{ role: "user", content: "Name three rivers." }],
  });
} catch (error) {
  if (error instanceof Anthropic.BadRequestError) {
    console.error("Bad request:", error.message);
  } else if (error instanceof Anthropic.AuthenticationError) {
    console.error("Invalid API key");
  } else if (error instanceof Anthropic.RateLimitError) {
    console.error("Rate limited - retry later");
  } else if (error instanceof Anthropic.APIError) {
    console.error(error.status, error.message);
  }
}
```